**Three levels compared: the contents of Anthropic's Prompt Engineering Interactive Tutorial**

The table of contents of Anthropic's Prompt Engineering Interactive Tutorial (GitHub repository anthropics/prompt-eng-interactive-tutorial) sorts its chapters into Beginner, Intermediate and Advanced levels. The course is no longer maintained and was written for models that have been retired.

| Level | Chapters | Titles |
|---|---|---|
| Beginner | 1 to 3 | Basic Prompt Structure; Being Clear and Direct; Assigning Roles |
| Intermediate | 4 to 7 | Separating Data from Instructions; Formatting Output & Speaking for Claude; Precognition (Thinking Step by Step); Using Examples |
| Advanced | 8 and 9, then the appendix | Avoiding Hallucinations; Building Complex Prompts (Industry Use Cases); Beyond Standard Prompting |

The levels differ in size. Beginner has three chapters, opening with prompt structure in Chapter 1, turning to clarity and directness in Chapter 2 and ending with role assignment in Chapter 3. Intermediate is the largest by chapter count, with four. Its Chapter 6 carries the unusual title "Precognition," which the parenthetical in the title explains as thinking step by step, and it sits between Chapter 5 on output formatting and Chapter 7 on examples.

Advanced contains the fewest numbered chapters. Chapter 8 deals with avoiding hallucinations, and Chapter 9 deals with building complex prompts for industry use cases. The appendix is listed under the same Advanced heading after Chapter 9. Titled "Beyond Standard Prompting," it has three topics: Chaining Prompts, Tool Use, and Search & Retrieval.